Get Invite is an endpoint of the Claude API that retrieves one organization invite, identified by its ID. The caller supplies that ID in the URL of a `GET` request to `/v1/organizations/invites/{invite_id}`, and the API answers with an `OrganizationInvite` object describing that single invite. In the example response, the object shows details such as the email address, the role and the status of the invite.